`review-cases/` is where you verify a file-based response in Enterprise Frontier Safeguards (beta). This Case bucket prefix holds one file per Safety Case, Anthropic's request that your team investigate messages. The check has three steps:

1. Write your response file to `review-responses/`.
2. Allow a day, since Anthropic checks on a schedule.
3. Open the Safety Case file and look for `status.type` set to `closed` and `status.reason.type` set to `responded`.

These paths are for Amazon S3. A Google Cloud Storage bucket set up with the Terraform file from the Claude Console starts each path with your Anthropic organization ID.